An upgrade test on Claude Platform is worth running at lower effort settings too, since a newer model at low effort can beat the older one at its default. Take 463 problems from Anthropic's SWE-bench Pro subset. The older model, Claude Fable 5.1 at default effort, solved 92.4% and cost $1.17 USD for each solved task. Its successor solved 94.6% at $0.39 USD, about a third of that cost, with effort set to `low`. The successor in this measurement was Claude Fable 5.2.